`inferenceCredentialKind` set to `interactive` makes Claude Desktop on 3P with Amazon Bedrock strict about the four `inferenceBedrockSso*` keys that in-app AWS sign-in requires. If the configuration contains only some of them, the app regards it as invalid. It writes an error to its log that names the keys that are missing, and it makes no connection until an administrator supplies those keys.